The first processed `user.tool_confirmation` event for a call is what the reference custom tool loop in Claude Managed Agents (TypeScript, beta) treats as the decision on that call.

```typescript
{ type: "user.tool_confirmation", tool_use_id: call.id, result: "allow" }
```

The sender doesn't matter, so a different client or an earlier run of the same process may supply it. The same rule creates a risk: a script able to use an API key, a Claude API access token or a self-hosted worker's cloud credentials can approve its own call. Keep those credentials out of the script's reach.